# Decision guide: is `/big-bets` the right Claude Code command?

`/big-bets` answers one question: which large job, such as a new feature or a cost fix, would make or save the most money? Claude studies your repository or idea in a cloud session, drawing on sources such as code, issues, git history, and the web. It returns ranked jobs, each with an estimated worth, and you decide which ones Claude takes on.

## First, can you use it?

- The command is in public beta on some plans.
- Organizations with the HIPAA configuration don't have it.
- On a Team plan, the message `Ask your admin to turn on /big-bets` means an Owner must switch on **Big bets** under **Organization settings > Claude Code**, at https://claude.ai/admin-settings/claude-code.

## Then, does your situation fit?

The command suits both work and personal projects at the moment you are picking the next large job.

| Your situation | What to look for with `/big-bets` |
| :- | :- |
| A cost keeps climbing | Work that brings down one of your biggest bills |
| Revenue is slipping away | Work that collects revenue you haven't billed or keeps customers from leaving |
| A goal looks unreachable | What Claude could build, and its time compared with a human team's |
| You have an idea | Its possible worth and its rank against other jobs |

The last row applies whether or not a repository exists. To aim the search at a goal, add a prompt after the command:

```text
/big-bets cut our cloud bill
```